A download URL in a Claude connector tool's result, listed under the experimental `io.modelcontextprotocol/files` extension, has rules about timing. List the file only after it's ready to fetch, and don't change the file while its URL is valid. Keep the URL valid for about an hour. If your storage can do so, let the URL serve more than one `GET` request.